Two colleagues at a software company disagree about a supplier contract. The procurement lead remembers the original liability wording, the finance director recalls a later change, and neither can say which text applies.

This confusion is the stated reason the amendment-history skill exists in the commercial-legal plugin of Anthropic's claude-for-legal repository. Its skill file puts the problem this way: "Contracts accumulate amendments. By the third amendment, nobody remembers what the original said or which version of a clause controls." To settle such a disagreement, the skill has Claude read the base agreement and every amendment in date order. It then either summarizes the changes across the contract or traces a named provision, such as limitation of liability, to the language that controls now. The result is a draft for a lawyer to review.